**Q: Adding a new group in Claude Enterprise is just creating it and dropping people in, right?**

No. Settings in a Claude Enterprise deployment cascade, so a change to one decision reaches the decisions below it. A newly added group needs four things before anyone in it goes live:

- **A surface grant**, which says which surfaces the group gets, such as Claude chat, Claude Cowork or Claude Code.
- **A connector scope**, since connectors are scoped per group.
- **A spend cap** for the group.
- **A dashboard filter**, so that the group appears in group-by-group adoption reads.

A new group is a Structure change, and Structure is what the other decisions attach their settings to. Apply the same check to any other change by asking what sits downstream of the setting you are about to touch.